**Q: My change to a Claude API workflow looks slightly faster. How do I know that isn't just jitter?**

Measure the noise directly. Run your current, unchanged setup on the eval twice and look at how far apart the two results land. That gap is your noise level. If the difference between the changed setup and the current one is inside the gap, the honest result is "can't tell". Don't write it up as "no change", because those are different claims: "can't tell" says your measurement couldn't resolve an effect, and it leaves open whether one exists. Reporting "can't tell" is a legitimate outcome of a latency test on the Claude API.